Enterprise integration, a full CRUD application and Snowflake data integration are the three use cases that the partner-built Zoom plugin for Claude places at the top of its complexity scale for Zoom Team Chat samples. In its `samples.md` reference, the enterprise case maps to zoom-erp-chatbot-sample, the create-read-update-delete app maps to task-manager-sample, and the Snowflake case maps to zoom-teams-chat-snowflake-sample. The reference rates each of these three Advanced.